**What comes back after editing a memory store**

A successful edit of a memory store on the Claude API returns HTTP 200 with the store itself in the body. In Anthropic's example response, the identifying fields are `id` and `type` (value `"memory_store"`), the editable fields are `name`, `description` and `metadata`, and the timestamps are `archived_at`, `created_at` and `updated_at`. The beta Update a Memory Store endpoint names this return type `BetaManagedAgentsMemoryStore`.